Getting sandboxes running again after restoring a self-hosted Claude Managed Agents database on Kubernetes takes one Helm run per environment. Bring your stopped workers back up beforehand, and work in the top directory of the old release's archive. For an environment whose release name and namespace are both `cma` and whose sandbox values file is `cma-values.yaml`, the run looks like this:

```bash
helm upgrade cma kubernetes/chart --namespace cma -f cma-values.yaml --wait
```

Other environments supply their own three values. What gets deployed is the sandbox chart, and the dispatcher restarts as a result.